**`claude-opus-5-6` input price on the Claude API? And the per-token multiplier?**

Input for `claude-opus-5-6` costs $4 per 1M tokens. Dividing $4 by 1,000,000 gives $0.000004 per token, so the multiplier is `0.000004`. In TypeScript, apply it to the `input_tokens` value from the token counting call, `client.messages.countTokens`:

```typescript
const countResponse = await client.messages.countTokens({
  model: "claude-opus-5-6",
  messages: messages,
  system: system,
});
const estimatedInputCost = countResponse.input_tokens * 0.000004; // $4/1M tokens
```

The product is in dollars. A count of 25,000 input tokens works out to $0.10, and 250,000 works out to $1.00. This constant belongs to `claude-opus-5-6`, so a different model needs its own price, and the result is an estimate that covers input only.